Halfway to the airport, Samuel, a regional sales manager, remembers that he needs last month's numbers pulled together before he lands. His laptop is shut and packed in his bag, and he has only his phone in the taxi.

According to Anthropic's Claude product overview page, he can start the task from his phone, and Claude keeps working in the cloud even when his laptop is closed. From anywhere, he can check in on progress, redirect Claude if it is heading the wrong way, or review the result once it is done, so the gate and the baggage carousel both work as places to look. This is available automatically on the Pro, Max, Ultra and Team plans, and Enterprise plans can opt in.